**Q: Okay, my Bedrock call to Claude worked, yay! But printing the response gives me a huge pile of stuff. Where's the actual answer hiding?**

The response from the `converse` method on Amazon Bedrock contains a lot of metadata, so you need to navigate through its structure to reach the generated text. In Python with boto3, where `client` is your Bedrock Runtime client:

```python
response = client.converse(
    modelId="us.anthropic.claude-haiku-4-5-20251001-v1:0",
    messages=[{"role": "user", "content": [{"text": "What's 1+1?"}]}]
)

response["output"]["message"]["content"][0]["text"]
```

Read the last line from left to right: `output` holds `message`, the assistant message the model produced. That message has a `content` list in the same format as a user message, `[0]` selects the first item, and `text` is the generated text. The ID in this example is the inference profile for Claude Haiku 4.5.